# How to install a Claude Code plugin and apply it without restarting

Claude Code plugins are managed from inside a session with `/plugin [subcommand]`. These steps take a newly installed plugin to a working state.

1. **Open the manager or act directly.** Typing `/plugin` alone opens the plugin menu. Adding a subcommand such as `list`, `install`, `enable`, or `disable` performs that action directly.
2. **Read the install summary.** Claude Code can activate a plugin as part of the install. The summary states either that it did so or that you need to run `/reload-plugins`.
3. **Reload if the summary asks for it.** `/reload-plugins` reloads every active plugin so that pending changes take effect with no restart. Its output gives a count for each reloaded component and flags any load errors.
4. **Handle the cache warning.** A reload can change which MCP (Model Context Protocol) tools are loaded and invalidate the prompt cache. In that case the command warns you and skips the reload. Pass `--force` to go ahead anyway.

```text
/plugin list
/reload-plugins
/reload-plugins --force
```

From Claude Code v2.1.260, `/reload-plugins` also works in non-interactive mode (`-p`), in the Agent SDK, and in the desktop app. Two limits apply on those surfaces: the command runs only on input typed directly into the session, and it doesn't apply changes to plugin MCP servers.

For a skill that you added or edited on disk during the session, the matching command is `/reload-skills`. It scans the skill and command directories again, makes the new or changed skills available without a restart, and reports how many skills are available and how many were added or removed.